**The agent has stopped, but are its files ready?**

Not necessarily. On a self-hosted Claude Managed Agents server, a session may already be idle while the files that the agent wrote are still being stored. Proof that a turn's outputs are fully copied comes from a preview file event that may change, is available only with the `self-hosted-files-2026-12-09` beta in the `anthropic-beta` header, and stays absent when the turn left the outputs unchanged. That event is `session.files_synced`.